# Reference card: where Managed Agents permission policies are available

Permission policies (`auto`, `always_ask`, `always_allow`) control which agent toolset, MCP toolset and custom tool calls can run in Claude Managed Agents. This card lists their status, platforms, models and retention terms.

**Status.** The feature is in beta, and its beta header is `managed-agents-2026-04-01`.

**Platforms.** Four platforms offer it, each in beta: the Claude API, Claude Platform on AWS, Claude Models on Google Cloud (Anthropic managed), and Amazon Bedrock. Some behavior works differently on Amazon Bedrock.

**Supported models.** Twenty models support the feature, grouped here by family.

| Family | Model IDs |
| --- | --- |
| Fable | `claude-fable-5-2`, `claude-fable-5-1`, `claude-fable-5` |
| Mythos | `claude-mythos-5-2`, `claude-mythos-5-1`, `claude-mythos-5`, `claude-mythos-preview` |
| Opus | `claude-opus-5-6`, `claude-opus-5-5`, `claude-opus-5`, `claude-opus-4-8`, `claude-opus-4-7`, `claude-opus-4-6`, `claude-opus-4-5-20251101` |
| Sonnet | `claude-sonnet-5-6`, `claude-sonnet-5-5`, `claude-sonnet-5`, `claude-sonnet-4-6` |
| Haiku | `claude-haiku-5-5`, `claude-haiku-4-5-20251001` |

Two of these IDs end in a date: `claude-opus-4-5-20251101` and `claude-haiku-4-5-20251001`. The only one with a `preview` suffix is `claude-mythos-preview`.

**Data retention.** Managed Agents is not eligible for zero data retention (ZDR), apart from self-hosted Managed Agents under Legacy ZDR. A session is a stateful resource, and its transcript remains until you delete it.